**Claude Data partners**

Claude Data is the Anthropic product, previously called Claude Dashboards, that lets teams ask questions of their company's data. When it became generally available on November 10, 2026, Anthropic named partners for it. According to Anthropic, the partners for Claude Data include Amplitude, Mixpanel, Omni, PostHog, Sigma, and ThoughtSpot.